# The path of one event from the log to the Activity Feed

Follow a single `anthropic_access` event for an organization that is enrolled in Access Transparency and whose transparency log already exists. The log is a beta Compliance API feature for eligible customers. A `cmek_preserve` event takes the same path.

**Append.** The event first becomes a leaf, meaning an entry in the log. Its position is assigned at this moment, and the position is not among the fields that make up the leaf.

**Serve.** Only after the append does `GET /v1/compliance/activities` return the event, with the position in the integer field `transparency_log_leaf_index`. No activity type other than these two ever has that field.

**Wait, if something breaks.** When a fault keeps the feed from obtaining the index, the feed holds the event back instead of publishing it without one. Nothing is lost, because the leaf is already written, and the event appears with its index when the fault is remediated.

**Read the leaf.** The entry bundle endpoint, `GET /v1/compliance/transparency_log/tile/entries/{index}`, returns consecutive leaf entries in binary form. Those entries are event plaintext: each event's canonical bytes. This content explains why the entire transparency log surface demands the Activity Feed's scope.

An event that has no leaf looks different on the feed. The `transparency_log_leaf_index` key is left out of it altogether and is not sent as `null`. A robust verifier still routes an absent key and a `null` value through the same logic.